**Outputs live in my bucket, so they outlast the session, don't they?**

*We host Claude Managed Agents ourselves with our own file store. I figured I could delete finished sessions and collect the agent's files whenever I get around to it.*

That order loses data, because deleting a session deletes its outputs. Download first.

Idle status isn't a safe cue either, since a session can go idle before your server has stored its outputs. Wait, with a time limit, for the `session.files_synced` event, which marks the end of copying for a turn. It's a preview event that requires the `self-hosted-files-2026-12-09` beta. If your wait runs out before the event shows up, the server might still be copying, so confirm that you hold every file before you delete the session.